**120 or 600 seconds: which one ends the wait?**

Claude asks to wait 120 seconds, while your wait tool entry allows 600. Answer by 120, the smaller number. Reaching it ends just that wait: Claude, on a model that supports the Claude API's async tools, may call `wait` again, and a job that never finishes keeps running until you end the call. Had both numbers been missing, nothing would cap the wait, which is a reason to consider your own cap. Note too that the cache is lost if a wait outlasts its lifetime. The two values are Claude's `timeout_seconds` and your `max_wait_seconds`.